Beta features of the Claude API are capabilities made available before their general release. They are offered early for two purposes: to get early feedback and to test new functionality. Context editing is one example. In the Anthropic TypeScript SDK, most beta API features are accessed through the client's `beta` property, and a particular one is enabled by adding its beta header to the `betas` field when creating a message.